A solo founder building a booking app keeps typing "it's broken" into his notes, then editing code without knowing what he is looking for. Step 1 of the Debugging Guide (`prompts/DEBUGGING_GUIDE.md`) in the archived `anthropics/riv2025-long-horizon-coding-agent-demo` repository gives the demo's coding agent a template for that moment.

The step is called "Stop and Analyze". Before acting, the agent uses the Think tool to write down four things:

```
[Think]: "I'm encountering [specific issue]. Let me analyze:
- Expected behavior: [what should happen]
- Actual behavior: [what is happening]
- Hypothesis: [possible root causes]
- Debug strategy: [investigation steps]"
```

The first two lines state the gap between what should happen and what does. The hypothesis lists possible root causes, and the debug strategy lists the investigation steps. The guide treats this thinking as an investment that prevents cascading failures.